**Ghost accounts in a Claude organization**

Ghost accounts are accounts that Okta SCIM provisioning created in a Claude Enterprise plan or Console organization with the wrong email. They may remain after an SSO/SCIM email mismatch is fixed, holding seats that can never be used. If they occupy all contracted seats, new logins fail with an out-of-seats error despite the corrected mapping. Contact Support to have them deprovisioned. Once they are removed, people with the corrected email may need to be re-invited or re-provisioned.